**Q: Keep-alive for a Zoom RTMS bot can't go below 3 seconds, correct? And what are the other timing defaults?**

Correct. The RTMS (Real-Time Media Streams) bot guide in the partner-built Zoom plugin, in Anthropic's anthropics/knowledge-work-plugins repository, sets a 3-second minimum for the keep-alive interval and enforces it in code:

```javascript
keepalive_interval_ms: 
    Math.max(parseInt(process.env.RTMS_KEEPALIVE_INTERVAL_MS) || 5000, 3000),
```

By default the bot sends a ping every 5 seconds (`keepalive_interval_ms: 5000`) and expects a pong within 15 seconds (`keepalive_timeout_ms: 15000`). Separately, it waits up to 5 minutes for the webhook (`webhook_wait_timeout_ms: 300000`). The webhook that the bot waits for is `meeting.rtms_started`.